**Troubleshooting: thinking and tool calls on the Claude Messages API**

These entries cover a Python SDK agent that calls `claude-opus-5-6` with adaptive thinking and a tool.

*Symptom: the API returns a 400 error after the loop sends tool results back.*
Check how the assistant message is constructed. The Claude API rejects a tool loop that edits thinking blocks (the content blocks carrying Claude's reasoning) or rebuilds them. Send the response back untouched, and place it before the tool result:

```python
messages.append({"role": "assistant", "content": response.content})
```

*Symptom: there is no thinking text to print.*
Look at the `thinking` parameter first. Thinking blocks have printable text when `display` is `"summarized"`:

```python
thinking={"type": "adaptive", "display": "summarized"}
```

*Symptom: some responses have no thinking block at all.*
This is expected. With adaptive thinking, `claude-opus-5-6` can skip thinking if the next step is obvious. When a thinking block does exist, it is first in the response. Code should inspect each block's `type` and should not assume that the first block is thinking.

*Symptom: the note before a tool call shows up under different labels.*
A remark that `claude-opus-5-6` makes ahead of a call, such as "I'll start with the product record.", arrives as a text block. It arrives as thinking when it is a progress update. A printer that handles both block types shows the note in either case.